There are three ways to free a Claude Code settings document: an owner removes unused documents in claude.ai, a group's settings are deleted, or the default settings are cleared. The last two help only if nothing else uses that document, and all three stop working when the organization has hit its settings history limit (a cap on stored versions) as well. These steps answer the case where an organization's documents, unused ones included, have reached their limit. The beta Claude Code Managed Settings API calls that case `settings_document_limit_exceeded` and returns HTTP 400.